**I heard the Reddit Ads by Markifact plugin for Claude can only make plain text ads. True?**

No, text is one of four formats. Markifact's listing in the Claude marketplace says that its Reddit Ads MCP, the Markifact component that the listing credits with doing the work, builds image, video, carousel and text ads. The same description covers more than individual ads: the MCP also builds campaigns and ad groups. One condition applies to all of this building, according to Markifact: each change waits for the user's approval, whether the item is a new campaign, an ad group or a carousel ad.